@Claude identity profiles, which are named and reusable bundles of policy, are applied additively when a session starts. The `config-guide` skill of the `claude-tag-troubleshoot` plugin states the rule this way: "every profile bound to any scope in the resolution chain is applied, additively." The scopes that a profile can be bound to are the organization, a workspace agent scope and a channel agent scope, and settings inherit from organization to workspace to channel.